The `cma-server` namespace is where a Kubernetes deployment of self-hosted Claude Managed Agents stores its agent identity signing key, the private key for tokens that name agents. Create the secret from the key file:

```bash
kubectl -n cma-server create secret generic cma-agent-identity --from-file=agent-identity/signing-key.pem
```

Afterward, open the server chart's values file and set `server.agentIdentity.secretName` to `cma-agent-identity`.